Amazon Bedrock is a partner-operated platform on AWS that provides access to Claude. It has two documented Claude integrations with nearly identical names. Claude in Amazon Bedrock is the one identified as `bedrock-mantle`, and Claude on Amazon Bedrock is the one identified as `bedrock-runtime`. Both are distinct from Claude Platform on AWS, which Anthropic operates.